**After adding a Deny for `CreateFile` and `CreateBatchInference`, my service role can still download earlier batch results from the workspace. Is IAM on Claude Platform on AWS ignoring the policy?**

IAM is doing what the policy says. Denying `aws-external-anthropic:CreateFile` and `aws-external-anthropic:CreateBatchInference` prevents new files and new batches from being created in that workspace, and its reach ends there. Getting, listing, cancelling and deleting are separate actions, so they remain usable wherever an Allow policy grants them. Downloading batch results falls under `GetBatchInference`, which the `Get*` wildcard in `AnthropicInferenceAccess` includes, and file downloads fall under `GetFile` in the same way. Any file or batch action that you also want blocked must be named in the Deny explicitly.